# Finding your way around an EFS Cloud Storage bucket

What lands where in a customer-owned bucket matters when you test Enterprise Frontier Safeguards (EFS, beta), because one folder's contents say nothing about another's. This tour uses a bucket named `acme-claude-retention` and the Anthropic organization ID `8a3f2c1e-5b7d-4e9a-a1c6-2f4e8d0b7c35`.

**The organization folder.** The top-level folder is named after the Anthropic organization ID. Safety Case files go inside it, in paths of this form:

```
<organization ID>/review-cases/<id>.json
<organization ID>/review-responses/<case_id>.json
```

Transcripts and Safety Cases aren't sealed, so your team can read them. The workspace's **Safety Case and Transcript storage** setting chooses their bucket.

**The `slab/` folder.** Objects under `safeguards-data/slab/` in the organization folder show that Sealed Safety Data arrives. To look, combine the `bucket_name` and `organization_id` from your apply command:

```bash
gcloud storage ls gs://acme-claude-retention/8a3f2c1e-5b7d-4e9a-a1c6-2f4e8d0b7c35/safeguards-data/slab/
```

Before listing, send the workspace some test requests that carry no sensitive data. On Claude Platform, use a credential for that workspace. Messages API requests there may return a 503 error with the code `storage_not_ready`, in which case you try again in a minute.

**Reading the result.** If the command still stops with "One or more URLs matched no objects.", contact your Anthropic account team. If it prints objects, Sealed Safety Data is reaching the bucket. That output doesn't show that Transcripts or Safety Cases arrive, so it can't confirm that files will appear under `review-cases/`.